The clock on a cached tool schema in the Claude API starts at the schema's most recent use and runs for up to 24 hours. An agent that sends the same tool definition in the morning and again in the evening therefore has its window counted from the evening request. This temporary cache belongs to strict tool use (`strict: true`), which compiles each tool's `input_schema`, the JSON Schema for its parameters, into a grammar.